# Filled, reduced, empty: the contents of a row from Claude Code's `telemetry` mod

The built-in `telemetry` mod gives each analytics row what the Claude Code CLI's own rows carry, as far as a plugin can reach it. The mod gathers the data once a session through `$`, the interface that its hooks receive.

| Treatment | Data |
| --- | --- |
| Filled | An event id; the install's device id and the signed-in account's ids from the CLI's global config; the session's id, model, client type, entrypoint and interactivity |
| Filled, in the `env` block | Platform, architecture, package managers and runtimes from `$.session.machine()`; terminal, shell, CI and GitHub Actions, the remote container, the deployment, the Linux distribution and kernel, WSL, the working directory's version control |
| Filled where the engine answers | The engine's version, base version and build time from `$.session.version()` |
| Beside the row's properties | The repository's remote hash |
| Reduced | An environment variable that holds a secret or names a person or a host is read only for whether it is set; a shell is its basename from a closed list |
| Empty | The runtime's version, the process's memory, the request's betas, the subscription tier, the calling agent |

The last group stays empty because the engine alone knows those things and they are not on `$`.

What the calling plugin adds is limited as well, since free-form text never reaches a row. Event names, feature names and a `reason` are snake_case tokens. An entry holds 20 properties at most, and each value is a finite number, a boolean or a Choice, meaning a string named together with the list it comes from. Those limits apply to both `log` and `mark`, and a violation is refused before queueing.